**Quick way to audit whether a project has the Anthropic managed Claude services on?**

List the enabled services for the project, substituting your project ID for `my-project-id`:

```bash
gcloud services list --enabled --project=my-project-id
```

Claude Models on Google Cloud (Anthropic managed) needs two names in that output: `claude.googleapis.com` and `anthropic-managed-claude.cloudpartnerservices.goog`. Finding just one isn't a pass. Calls fail when the first is missing, since it serves the API and defines the IAM permissions. The second is what attributes the project's usage to your Google Cloud Marketplace subscription. Services are enabled per project, so run the check separately for each project that makes calls.